**Which slash commands Claude can run for you**

Hana, a freelance web developer, noticed that Claude Code ran the security review itself when she asked in plain words to have her branch checked. Later she asked Claude to run `/compact` the same way, and it couldn't.

The difference comes from the Skill tool, which is the tool Claude uses to invoke skills. A few built-in commands are also reachable through it, among them `/init` and `/security-review`, so Claude can call those on Hana's behalf. Other built-in commands, `/compact` among them, aren't available through the Skill tool. For `/compact`, Hana types the command at the prompt herself. For `/init` or `/security-review`, she can either type the command or let Claude invoke it.